"Content policy enforcement with Claude", a cookbook in Anthropic's claude-cookbooks repository, reports that its moderation pipeline got 21 decisions right on the 22 labeled samples across its three domains: ad creatives, product listings, and comments and reviews. The one miss was a borderline comment in which a new account linked its own blog, which may or may not be promotional. The cookbook's fix is to sharpen one field description in the schema, leaving the rules and the engine unchanged.